Chart.js visualizations can be added to a Claude newsletter artifact through a follow-up prompt, making new data and trends immediately visible. Claude Academy's sample reads: "Add Chart.js visualizations: customer sentiment (positive vs issues, 4-week trend), engineering velocity (features shipped per week), pipeline breakdown by stage with values. Use line charts for trends, bar charts for comparisons." The prompt names each dataset and sets the chart type to use.